**Code review: an `env` block in a Claude Code project settings file**

A pull request adds this block to a repository's project settings, intending to configure Claude Code for every contributor:

```json
{
  "env": {
    "CLAUDE_CODE_ENABLE_TELEMETRY": "1",
    "CLAUDE_CODE_EXPERIMENTAL_MCP_EVENTS": "1",
    "CLAUDE_CODE_EXPERIMENTAL_CODE_MODE": "1",
    "CLAUDE_CODE_EVEN_MORE_DANGEROUSLY_SKIP_PERMISSIONS": "1"
  }
}
```

**`CLAUDE_CODE_ENABLE_TELEMETRY`.** The value is right: `1` enables OpenTelemetry data collection for metrics and logging, and it is a prerequisite for configuring OTel exporters. The location is wrong, because Claude Code ignores the variable in project and local settings. Move it to the shell, user settings or managed settings.

**`CLAUDE_CODE_EXPERIMENTAL_MCP_EVENTS`.** This line will do nothing here either, since project and local settings are ignored for it. Where it does count, `1` turns on MCP events, and it needs Claude Code v2.1.345 or later.

**`CLAUDE_CODE_EXPERIMENTAL_CODE_MODE`.** A value of `1` starts sessions in Code Mode, an experimental feature that has version and account requirements. The variable doesn't count in every settings file, so verify both the location and the requirements before relying on it. A value of `0` keeps Code Mode off, and in managed settings `0` blocks it for an organization.

**`CLAUDE_CODE_EVEN_MORE_DANGEROUSLY_SKIP_PERMISSIONS`.** Remove this line. Claude Code ignores the variable in a settings `env` block, so moving it to another settings file would not help; it has to be set in the environment that launches Claude Code. On v2.1.311 or later, `1` runs dangerous `rm` commands with no prompt in `bypassPermissions` mode. That removes a safety prompt for destructive deletes, although there are cases where the prompt stays on.

Requested changes: drop the last entry, relocate the first two, and confirm the third.